**Finance wants Claude Enterprise costs in our own system for chargeback. Can this be automated, and can any admin create the key?**

It can be automated with the Analytics API, which pulls Claude Enterprise usage and cost data programmatically into your own finance tooling. It's the surface intended for reconciliation and chargeback, and it breaks usage and cost down by group. As for the key, a Primary Owner generates it, so bring that person in when you set up the integration. Note the scope as well: the Analytics API reads usage, while setting per-member caps is the job of a different interface, the Spend Limits API.